**Q: To change the commission on a listing through Claude's Turbooffice plugin, I'd be using the `deal` skill, right?**

No, commission belongs to the `agreement-terms` skill. In the Turbooffice plugin, which works real estate deals in TurboOffice from Claude, `agreement-terms` handles two things: a deal's pricing and the period of its agreement. On the pricing side, it can move a listing or a buy deal to another pricing plan and adjust the commission or a fee. On the period side, it can extend or shorten the listing period or the engagement period.